**Q: I thought web search results were paid for once, through the search fee. Why do my input tokens stay high on follow-up messages with Claude?**

The search fee doesn't cover the text of the results. Content returned by Claude's web search tool counts as input tokens, and this applies in two situations.

The first is within a single turn: while Claude keeps searching, results it has already retrieved count as input. The second is across turns: when the conversation continues, those results count as input tokens again in later requests. In the Messages API you send the assistant's content blocks back, including each result's `encrypted_content`, and the API decrypts it to restore the results in Claude's context. These token costs are additional to the Claude API's $10 USD per 1,000 searches.